Request fields that stay fixed, features that are unsupported, a dedicated set of errors, an SDK helper and data retention terms: these come along when a Claude API application stops re-uploading history and sends only each call's new messages. The mechanism is a message thread, requested through the `thread` field. Writing that field from intuition is the wrong approach, since it has documented request shapes to follow. The retention terms need the developer's own decision to accept them before the feature is adopted.